Ravi's company hosts a server that exposes its expense tools to Claude over the web. He wants his bundle to point at it, and to save users a step he considers pasting the team's API key into the configuration.

A Claude plugin references a remote MCP server by URL in `.mcp.json`, a file at the plugin root:

```json
{
  "mcpServers": {
    "expenses": {
      "type": "http",
      "url": "https://mcp.example.com/mcp"
    }
  }
}
```

Here `expenses` is the entry's name and `url` is the server's address.

The key must stay out. API keys and other secrets don't belong in `.mcp.json`, because every person who installs the plugin receives its files. On claude.ai and in Cowork, each user connects the server from the plugin's page and signs in through the server's OAuth flow.